Wen is restructuring a large inventory codebase with Claude, a job that runs across many steps. At the High effort level she wants deeper reasoning than she is getting. At Max she watches her usage drain quickly, so she has been flipping between the two.

There is a level between them. Extra high (xhigh) effort is designed for long-running coding and agentic tasks, and it offers deeper reasoning than High without the full token cost of Max. Effort is the setting that controls how much thinking Claude applies to a response. Extra high is available on Claude Opus 4.7 and newer models, so Wen first checks the model name next to the send button in the Claude app. With a qualifying model selected, she clicks that name, clicks "Effort" and chooses Extra high.